A recipe-costing service for restaurant groups pays for every Claude request itself, and its lead developer wants each group's usage to land on that group's own Anthropic bill. Her open question is who to try it on first.

Linked billing, a beta feature of Claude Platform OAuth on the Claude API, fits this goal: a customer approves the app, and the app's back end then bills requests to that customer's Claude organization. The work of linking a customer and billing requests to them starts with a test customer, so that is her first connection.

For the approval step, a person with the Admin or Billing role selects the organization on `auth.claude.com`. Only requests that send `billing_policy` need the beta header `user-profiles-billing-2026-10-01`. Endpoints, parameters, and behavior can change during the beta, and it might not be suitable for production use.